A market research firm maintains its own orchestration code for long-running agent jobs and wants to hand that work to the platform. It also hopes the agents' sandbox can run on the firm's own machines. The firm currently calls Claude through Microsoft Foundry.

The features in question are Managed Agents and self-hosted sandboxes, and Foundry supports neither. Google Cloud Vertex AI also lacks both.

Managed Agents is in beta on three platforms: the first-party Claude API, Claude Platform on AWS and Amazon Bedrock. The Bedrock version uses a different SDK client and has fewer features. Self-hosted sandboxes have a narrower reach, being in beta only on the Claude API and Claude Platform on AWS.

Since the firm wants both features together, Bedrock drops out as well. Its remaining options are the first-party Claude API and Claude Platform on AWS, with both features in beta on each.